**Restricting which github.com accounts can be linked to a Claude organization**

An Owner on a Claude Team or Enterprise plan can stop both members and Owners from linking unapproved github.com organizations or personal accounts. The method is to allow the approved accounts on the Git providers page and then switch on **Only allowed accounts can be linked**, which starts out off. Existing links aren't cut by this change. An already-linked account that is missing from the allowed list goes on working until it is unlinked.